Marisol runs a small pottery studio and wants a website where students can book classes, plus a phone version of the same thing. She already spends much of her planning time chatting with Claude and would rather describe the app there than learn a separate development tool.

The Claude marketplace has a plugin for this job: Replit, listed under the tagline "Turn ideas into apps and websites instantly." The listing describes Replit's MCP server as letting users create, update, and manage full-stack web and mobile applications directly from Claude using natural language. Web and mobile are both named, which covers the two things Marisol wants. The three verbs matter to her too, since she can make the booking app, change it later, and manage it by writing ordinary sentences in Claude. The plugin's page carries an "Add to Claude" link.